System reminders are messages that Claude Code adds to the conversation while a Claude Agent SDK session runs. They sit alongside the prompts your code sends and give Claude context, for example the contents of your CLAUDE.md project instruction files. Claude Code does not place them in the system prompt. As a result, most reminders reach Claude under either setup: the `claude_code` preset, which is the system prompt of the Claude Code CLI, or a string you wrote yourself and passed as `systemPrompt` (`system_prompt` in Python).